**Q: My business partner says AI like Claude has basically no weak spots anymore and we can stop double-checking it. True?**

That belief is mistaken. Generative AI such as Claude has current limits, and four of them are worth knowing by name:

- **Knowledge cutoffs:** its information can be outdated, which matters for things like recent regulatory changes or pricing trends.
- **Hallucinations:** it may confidently invent something that sounds plausible but isn't real, such as a trade association that doesn't exist.
- **Context window size:** the context window, meaning how much the model can take in at once, has a limited size.
- **Complex multi-step reasoning:** problems that need many linked steps remain a weak area.

Because of these limits, keep human oversight in place, especially where acting on a wrong or stale answer could cost you money.